The return policy's hard limits at the made-up Tamberwick Home support desk, 30 days and final sale, are not enforced by `Backend.create_return`; they exist only as text in a prompt. That prompt belongs to a subagent that reads little, wraps three API calls in a four-step procedure and a policy, and speaks in a persona at odds with the brand voice. This subagent is `returns`, and the answer key for the anthropics/single-agent-loop-kit support-desk example assigns it the verdict `fold`.